**Capturing a Zoom screen share that is already in progress**

Someone may already be sharing a screen at the moment a Zoom Meeting SDK app on Windows sets up its share capture. The partner-built Zoom plugin (anthropics/knowledge-work-plugins) handles this case in its screen share example. After `SetEvent()` attaches the share event listener to the share controller, it asks for the current sharer's user ID and begins capture immediately with `startShareCapture()` if that ID is not 0. The function that supplies the ID is `getSharingUserId()`.

```cpp
g_shareController->SetEvent(g_shareEventListener);

unsigned int sharingUser = getSharingUserId();
if (sharingUser != 0) {
    startShareCapture();
}
```